**Verifying that a proxy overwrites `Anthropic-Allowed-Tenant-Ids`**

The `Anthropic-Allowed-Tenant-Ids` header, a tenant allowlist for Claude for Government, must be overwritten by your proxy rather than appended. To test this, set the proxy's allowlist to a tenant ID you do not own and have a test client send its own copy of the header containing your real tenant ID. Read the HTTP status:

| Status | Meaning |
|---|---|
| 403 | Correct: the proxy's value wins |
| 400 | Two headers reached the server |
| 200 | The client's value reached the server |